To have a Claude API response generated from a cache that is already filled, the application must load the context before the question is submitted. The start of typing is the signal: a background request begins populating the prompt cache at that moment and finishes while the person is still composing the question. On submission the context is waiting in the cache. The Claude Cookbook recipe dated May 15, 2025 calls this flow speculative prompt caching.